**Isn't pairing a model with itself as advisor pointless? I thought the advisor had to be stronger.**

Claude Code only requires the advisor, the second model Claude consults during a task, to rank at or above the main model, so equal pairings are accepted and have their uses. With Opus as both main model and advisor, a second Opus reviews the first. That suits high-stakes tasks where an independent check matters more than cost.

Fable main with a Fable advisor is the highest-capability pairing when Fable is available, and Claude Code won't apply an Opus or Sonnet advisor to a Fable main model anyway. Versions still count: Opus 5 accepts Opus 5 or later, not Opus 4.8. The advisor feature itself is deprecated.